Mei unzipped a download into a folder on her workstation a few minutes ago, and now she isn't sure that it worked. A master's student about to integrate several batches of scRNA data, she doesn't want to begin before knowing whether Claude Code has picked up the single-cell deep learning guidance.

A command settles it. After installing the scvi-tools skill (the scVI-Tools skill bundle for deep learning-based single-cell analysis) in `~/.claude/skills/`, she starts Claude Code and runs:

```
/skills
```

She then checks that scvi-tools is listed. The installation she is verifying consists of the skill's ZIP file unzipped into a new folder named `scvi-tools`, so the location to compare her files against is `~/.claude/skills/scvi-tools/SKILL.md`.